**Code review: a shared result builder for browser and custom tools**

This Python helper comes from an agent loop that combines the Claude API's browser use tool (`browser_toolset_20260801`) with a custom `lookup_order` tool. `state` is a `browser_state` block, which reports the open tabs.

```python
def build_result(call_id, text, state, failed):
    return {
        "type": "tool_result",
        "tool_use_id": call_id,
        "toolset_name": "browser",
        "is_error": failed,
        "content": [{"type": "text", "text": text}, state],
    }
```

**Comment 1.** `toolset_name` is stamped on everything. Calls to the toolset's member tools need exactly `"browser"`, but the answer to `lookup_order` must not have the field.

**Comment 2.** `state` is also attached to `lookup_order` answers. The API accepts `browser_state` only on results that answer a browser member call, one per result at most, alongside `text` and `image` blocks.

**Comment 3.** `state` is attached on failure. An `is_error: true` result carries explanatory text and `toolset_name`, never `browser_state`.

Each of these produces `invalid_request_error`. A revision:

```python
def build_result(call_id, text, state, failed, is_member):
    result = {
        "type": "tool_result",
        "tool_use_id": call_id,
        "content": [{"type": "text", "text": text}],
    }
    if failed:
        result["is_error"] = True
    if is_member:
        result["toolset_name"] = "browser"
        if state and not failed:
            result["content"].append(state)
    return result
```

**Comment 4.** Route members that the application has disabled or never implemented through the failure path, with text such as `Error: javascript_exec is not enabled in this environment.`

**Comment 5.** Successful `new_tab`, `switch_tab`, `close_tab` and `list_tabs` results need their own builder, because their `content` is the `browser_state` block alone.